**Reviewing important work with fresh eyes**

When Claude Code has produced important changes while nobody was watching, a second reviewer should look at them without knowing the history of the work. A newly opened session can do this, and so can a sub-agent, as long as it carries no recollection of how the code came together. If you already use sub-agent code review ahead of pull requests, the same method applies here. The practice is called getting a cold second opinion.